**Could someone sketch the join that puts names on November 2026's project cost rows? Python preferred.**

Start by calling the Claude Enterprise Analytics API with the report's Analytics API key: Get Chat Project Usage for `claude_proj_` IDs, Get Project Usage for `chan_` IDs. Send `starting_date=2026-11-01` and `ending_date=2026-12-01`, because the end date is exclusive. Collect every page, then match on ID. Below, `projects` holds the parsed JSON project entries and `rows` holds the Usage and Cost Analytics API report's rows.

```python
def label_rows(rows, projects):
    names = {p["project_id"]: p.get("project_name") for p in projects}
    for row in rows:
        project_id = row["group"]["claude_project_id"]
        print(names.get(project_id) or project_id, row["cost"]["amount"])
```

The fallback to the ID matters because either endpoint can leave a project without a `project_name`. Amounts are decimal strings in cents. Grouping by project is in beta, for Claude Enterprise organizations with access to project tags.